Every morning, a surf school wants a briefing built from one tide site and one swell-forecast site, with the rest of the internet closed.

Claude Managed Agents handles this with `limited` networking, which denies outbound access by default, plus two lists. First, the environment names both sites:

```json
{
  "networking": {
    "type": "limited",
    "allowed_hosts": ["tides.example.com", "swell.example.com"]
  }
}
```

Second, the same sites are entered in `allowed_domains` on the `configs` entry of `web_fetch` or `web_search` in the agent toolset. The environment entry matters because `allowed_hosts` applies to these tools: unmatched hosts produce fetch errors and omitted search results.

If the school would rather shut particular sites out, the tool accepts `blocked_domains` for that purpose. One side effect deserves attention: both hosts in `allowed_hosts` become reachable from the sandbox, not only from the web tools.